Claude Tag, Anthropic's Claude agent that works in Slack, acts with its own service accounts when it takes part in a Slack group DM. A service account is an account provisioned for Claude itself, separate from any person's login. This is the same identity model that Claude Tag uses in Slack channels. Claude does not take on the identity of whichever participant sent the request, and it does not act as any other individual user in the group conversation. An organization Owner provisions this identity for Claude.